A channel's own Bundle is a Bundle that Claude Tag creates for a channel and that people change in claude.ai. It's an example of the Bundles that Claude Tag manages for itself, a group that the Claude Tag API keeps out of reach. These Bundles are missing from the API's Bundle lists, and a request for one of them returns `404`. The Claude Tag API is in beta and restricted to Claude Enterprise organizations.